**Decision Guide: Whether and How to Read Anthropic's Skills Guide**

Three questions help a reader decide how to use Anthropic's "Complete Guide to Building Skills for Claude." A skill, in this context, is a folder of instructions that teaches Claude to handle a particular task or workflow.

**1. Is the work repeatable?** The guide says skills are powerful when a workflow repeats. The cases that it lists are orchestrating multi-step processes, producing documents that follow a team's style guide, doing research with a consistent methodology, and turning specs into frontend designs.

**2. Does the reader belong to one of the intended audiences?** The guide names three groups:

- Developers who want Claude to follow specific workflows consistently.
- Power users who want Claude to follow specific workflows.
- Teams looking to standardize how Claude works across their organization.

**3. Is the skill standalone, or does it enhance an MCP integration?** The answer determines which of two reading paths to take.

- For a standalone skill, the guide recommends focusing on Fundamentals, Planning and Design, and categories 1-2.
- For enhancing an MCP integration, the guide points to the "Skills + MCP" section and category 3.

The technical requirements are the same on both paths. The guide leaves readers to choose the material that is relevant to their own use case.